**Claude Code on Claude Models on Google Cloud (Anthropic managed)**

Claude Code, version 2.1.307 or later, can reach Claude models through Claude Models on Google Cloud (Anthropic managed). It uses Application Default Credentials (ADC), the Google sign-in created for local development by this command:

```bash
gcloud auth application-default login
```

Sign in with the account that has `roles/claude.user`, and rerun the command if you used a different one. You don't need to log in to an Anthropic account or log out of one. Usage is billed through Google Cloud Marketplace, like any other request to the service.